An environment, in Claude Managed Agents (beta), is the configuration that determines where sessions run. A session is a running agent instance performing a task. Two kinds of location are available to an environment: a cloud sandbox that Anthropic manages, or a self-hosted sandbox on the developer's own infrastructure. Creating an environment is the second step of the workflow, after creating the agent and before starting a session.